**Q: My TypeScript Agent SDK result says `fast_mode_state: "cooldown"` and there's no reason code next to it. Is that a bug, and do I have to turn fast mode back on?**

It isn't a bug, and you don't need to re-enable anything. `fast_mode_state` on `SDKResultMessage` takes one of three values: `"on"`, `"off"` or `"cooldown"`. The third one shows up during the waiting period that follows a fast mode rate limit. For that period Claude Code supplies no reason code, so `fast_mode_disabled_reason` is absent. Once the cooldown expires, Claude Code switches fast mode back on by itself.